**Q: What's the right order of steps to read activity records for a Claude Console organization? Key first, or feature first?**

Feature first. Activity records, known as the Activity Feed, are read through the Compliance API, which reads records for audits. In a Claude Console organization, the credential for this is a Console Admin API key, the type that manages the whole organization and that only admins create.

Timing is the catch: it's a key created after the Compliance API is turned on that can read activity records through it. The sequence is therefore:

1. Get the Compliance API turned on. If your organization is linked to a parent organization, it is turned on once for the parent.
2. Have an admin create a Console Admin API key.
3. Use that key to query the Activity Feed.